**Q: Finance wants to know what Claude in Academy will add to our bill. I figured it's a paid add-on or needs extra seats?**

It's neither. Claude in Academy, the Team and Enterprise setting that lets users use Claude in Claude Academy, carries no separate charge, and it doesn't add seats or use them up. Each question asked in Claude Academy counts toward that user's normal Claude usage, just as a chat message does.

What that means for the bill depends on your plan. On usage-based Enterprise plans, the questions are billed as usage, the same as chat. On Team and seat-based Enterprise plans, your existing monthly spend limits apply if your organization has usage credits turned on.